**Admin permissions in Claude Enterprise**

Admin permissions delegate specific admin access, such as billing or user management, in a Claude Enterprise organization. They apply only to members in a custom role. Members on the built-in User, Admin, Owner or Primary Owner roles keep the access their role grants and can't be given them. To assign specific admin permissions, change the member to a custom role and add them to a group assigned to a role with those permissions. Doing so removes their previous built-in role access.